**We have a pile of federation rules in our Anthropic organization and I can't remember which service account each one points to. Does the list call tell me?**

Yes, look at the `target` object on each rule. In the example response for the Claude API's List Federation Rules endpoint (`GET /v1/organizations/federation_rules`, beta organization API), `target` has `type` set to `"service_account"`, a `service_account_id` that begins with `svac_`, and a `service_account_name`:

```json
"target": {
  "service_account_id": "svac_01SDCCSbTxrXDpWc1phhtcfK",
  "type": "service_account",
  "service_account_name": "service_account_name"
}
```

The `svac_` ID belongs to the service account and is different from the rule's own `id`, which has the `fdrl_` prefix in that example.